`ContentBlockParam.ofDocument(doc)` wraps a `DocumentBlockParam` so that it can be placed in a user message in the Claude Java SDK. The wrapped document goes into a list given to `.addUserMessageOfContentBlockParams(...)` on the request builder. A text block made with `ContentBlockParam.ofText(...)` can sit in the same list to carry the instruction.

```java
import com.anthropic.models.messages.ContentBlockParam;
import com.anthropic.models.messages.TextBlockParam;

// doc is a DocumentBlockParam
.addUserMessageOfContentBlockParams(List.of(
    ContentBlockParam.ofDocument(doc),
    ContentBlockParam.ofText(TextBlockParam.builder().text("Summarize this").build())))
```